**Q: All my favorite skills and agents live in `~/.claude` and none of them show up in the cloud. What gets left behind, and how do I fix it?**

User-level Claude Code configuration lives on your machine rather than in the repo, so cloud sessions don't have it. That includes:

- `~/.claude/CLAUDE.md`
- `~/.claude/skills/`, `~/.claude/agents/`, and `~/.claude/commands/`
- Plugins enabled only through user-scoped `enabledPlugins` in `~/.claude/settings.json`

For skills, agents, and commands, commit them to the repository's `.claude/` directory, which arrives with the session's clone. A cloud thread in a project can still skip them. Skills have a second route as well: cloud sessions automatically load the skills you enable on claude.ai.